An application talks to a Claude Managed Agents (beta) session by sending events and reading events. To pass in a user message or a tool result, it calls `POST /v1/sessions/{session_id}/events`, named SendEvents. Reading has two options. Polling through pages of events uses `GET /v1/sessions/{session_id}/events`, named ListEvents. Receiving them as a server-sent events (SSE) stream uses `GET /v1/sessions/{session_id}/events/stream`, named StreamEvents, which the Go SDK exposes as `client.Beta.Sessions.Events.StreamEvents`.